**Q: Does Claude for M365 scrub all tokens and keys from fetched URLs before they hit our OTEL collector?**

No, only a fixed list. In web addresses Claude fetches, the values of `AWSAccessKeyId`, `Signature`, `sig`, `X-Goog-Signature`, `X-Amz-Signature`, `X-Amz-Credential`, and `X-Amz-Security-Token` are replaced by `REDACTED`, in any mix of upper and lower case. An address carried as a parameter's value, as in a link a mail filter has rewritten, is treated the same way, one level deep. Every other parameter, other tokens and keys included, reaches the custom OpenTelemetry collector as written:

```
Fetched:  https://example.com/report.pdf?sig=abc123&token=xyz789
Recorded: https://example.com/report.pdf?sig=REDACTED&token=xyz789
```